platform.claude.com/data-controls/retention is the address of the Claude Console's Data retention page, which an organization admin uses to verify workspaces that split customers by zero data retention (ZDR) eligibility. If a dropdown menu appears at the top, the admin selects each workspace in it. The workspace for ineligible customers should show standard (30-day) data retention, and the one for eligible customers should not. This review is needed because an incorrect setting produces no error.